**Q: Our logs have a mix of Anthropic IDs in them. How can I recognize the ones that belong to plugin marketplaces? I figured they'd be plain UUIDs.**

They aren't plain UUIDs. A plugin marketplace, the container that Plugins live in, has an ID that begins with `marketplace_`. An example is `marketplace_01HxQ3v9KpZ2mTn8RwLc4Ys7`.

You'll find it in the `id` field of each object returned by List Plugin Marketplaces, `GET /v1/organizations/plugin_marketplaces`, a beta endpoint of the Claude Plugins API. The ID is separate from the `name` field, which holds a label such as `engineering-tools`. The Plugins API is for Claude Enterprise organizations only and is not offered to Claude Console organizations or organizations with HIPAA readiness enabled.